# Design note: keeping plan mode across Claude Code surfaces

**Goal.** A team starts work in plan mode, one of Claude Code's permission modes, and wants a conversation that ended in plan mode to resume in plan mode from the VS Code extension, from `claude -p` scripts and from the CLI.

**Version.** Require Claude Code v2.1.246 or later. Restoring plan mode on the VS Code path and on the non-interactive `claude -p` path depends on it.

**VS Code.** In the extension's chat panel, a conversation that ended in plan mode resumes in plan mode. Some exceptions are specific to VS Code, so restoration there isn't unconditional.

**Scripts.** A `claude -p --resume` or `claude -p --continue` run keeps plan mode only if every row below holds.

| Item | Requirement |
| :- | :- |
| `--permission-prompt-tool` | Passed, so the plan can be presented for approval |
| `--permission-prompts none` | Not passed |
| `--permission-mode`, `--dangerously-skip-permissions` | Not passed |
| `--fork-session` | Not passed |
| Channels | The run isn't started through them |
| `permissions.denyInsteadOfPrompting` | Not on |
| `ExitPlanMode` tool | Not removed by any deny rule |

If any row fails, the run starts in the mode a new `claude -p` run would use.

**Shared configuration.** The last two rows reach beyond scripts. When plan mode fails to return after a command-line resume or after `/resume` inside a session, a deny rule removing `ExitPlanMode` and an active `permissions.denyInsteadOfPrompting` setting are both causes to check. The team's settings therefore leave that setting off and contain no deny rule that removes the tool.